To catch AI components in upcoming launches, one agent in Anthropic's claude-for-legal repository looks for model and product terms ("AI", "ML", "model", "LLM", "GPT", "Claude", "Gemini", "Copilot"), technique terms ("machine learning", "neural", "algorithm", "fine-tun", "train", "embeddings") and output terms ("generated", "generative", "synthesized", "recommendation", "prediction", "scoring", "classification"). Vendors like OpenAI, Anthropic, Google AI, Cohere and Mistral are also triggers. The words "personalized" and "intelligent" matter in feature descriptions, while "automated" and "auto-" matter alongside a decision or action. This is the AI governance list of launch-watcher, in the Product Counsel Plugin.